Whether Claude's sandboxed code adds a charge on top of tokens is decided request by request on the Claude API. If Claude searches the web and then runs its own script to total some figures, that script carries no extra fee, just like the code used to filter web results (dynamic filtering). The condition is that the request includes `web_search_20260209`, `web_fetch_20260209` or a later version of those tools. A request lacking all of them is billed at the standard price for the code execution tool.